**`seen` event IDs across a reconnect and across a restart**

`seen`, a set of handled event IDs, stops a Claude Managed Agents client with async tools from starting a call twice while it replays the event history. The history is needed because a call can wait while the session is `running`, so the latest idle might omit it. A restart empties the set, and the history also lists answered calls, so check your own record first. For a recorded call, send its result when you have it, or an error result saying the outcome is unknown if the work was lost. In Python:

```python
history = [e for e in client.beta.sessions.events.list(session.id) if e.processed_at]
```